**Q: I assumed I could set "only when @-mentioned" once on the Slack workspace and let all channels inherit it. How do I do that with the Claude Tag API?**

You can't, because only a channel stores `reply_mode`, the setting for how Claude takes part in a channel. In a workspace's JSON it is always `null`. Sending a non-`null` reply mode to a workspace returns `400`, and so does sending one to a channel that can't store a reply mode.

To get mention-only behavior, update each channel and set `reply_mode` in its `settings` to this object:

```json
{"type": "mention_only"}
```

This applies to the Claude Tag API beta, which is available to Claude Enterprise organizations only.